If Anthropic's access to one of your customer-managed encryption keys is removed, your key management service keeps refusing Anthropic's attempts to use that key. Organization webhooks, a beta feature of the Claude API, report this ongoing refusal and also report the key working again afterward. To receive both, list `external_key.failed` and `external_key.recovered` in your endpoint's `enabled_events`. The recovery event follows only a failure event that Anthropic has sent. Both names carry the Admin API's term for such a key, which is external key.